Nothing is in the approval queue, yet the agent claims to be waiting. That is what an engineer at a 3D-printing bureau sees on a quoting job that runs on Claude Managed Agents with a self-hosted sandbox, where a worker on the bureau's own hardware claims the work.

The stream showed `session.status_idle` with `stop_reason.type` of `requires_action`, but there is no pending `agent.tool_use` or `agent.mcp_tool_use` evaluated as `ask`, and no `agent.custom_tool_use` to answer. In a self-hosted sandbox, that combination means the worker failed the work item it claimed. The typical cause is a memory-store mount error, which is logged only on the worker host.

The client should not `continue` forever on it. Surface the failure, repair the host, then re-queue the work with an interrupt, shown in TypeScript:

```ts
await client.beta.sessions.events.send(session.id, {
  events: [{ type: 'user.interrupt' }],
})
```